**The `tags` filter with `claude_apps` in the SDK and `ant` CLI**

The `tags` parameter filters reports from Claude Platform's Usage and Cost Analytics API (beta header `analytics-usage-cost-2026-08-24`) when you use the SDK or the `ant` CLI. For chat and session tags, it nests each key and its values under `claude_apps`. In JSON:

```json
{"claude_apps": {"cost_code": ["CC-4410"]}}
```

The parameter is `--tags` in the CLI and `Tags` in C# and Go. The nested name is `claudeApps` in Java and PHP, and `ClaudeApps` in C# and Go.